Roughly 100 words of a skill, its name and description, stay in Claude's context at all times. The body of `SKILL.md`, kept below 5k words, arrives only when the skill triggers, and bundled resources come in as Claude needs them, with no size limit given since a script can run without being read into the context window. This three-level scheme for using context efficiently is called progressive disclosure, a design principle set out by the skill-development skill in Anthropic's plugin-dev toolkit for Claude Code plugins.